Tomás got a 200 response and a new hostname from Anthropic, updated his inventory tool's MCP (Model Context Protocol) server URL to a subdomain of it, and then watched the traffic get rejected. He has checked the spelling of the URL twice and is thinking of creating everything again.

His tunnel is missing a setup step. In the Claude API's Tunnels API, a tunnel newly created with `POST /v1/tunnels` rejects MCP traffic until at least one CA (certificate authority) certificate is added to it. A successful creation response means the tunnel is provisioned, not that it accepts traffic yet.

Tomás should add a CA certificate to the tunnel he already has. Calling `POST /v1/tunnels` again would only allocate another hostname with the same restriction. The Tunnels API is in research preview, needs the `anthropic-beta: mcp-tunnels-2026-06-22` header, and may change without a deprecation period.